**Q: I've been editing the system prompt whenever my Claude app needs new behavior mid-chat. Is there a better mechanism, including for temporary instructions?**

Yes. Claude Platform supports mid-conversation system messages, which add a system instruction partway through a conversation. The top-level system prompt stays untouched, and so does the cached prefix (the earlier prompt content that prompt caching reuses) before the new message.

For temporary instructions, use the variant called a turn-scoped system message. It applies only until the next user message. After that it remains in the history, but it renders nothing and costs no input tokens. A note such as "answer this one as a bullet list" fits that variant well.